# Reference card: names and images users see in Claude Desktop on 3P

Four managed-configuration keys affect whose name or picture appears in Claude Desktop on 3P (third-party mode).

| Key | Type | Since | What it shows |
| - | - | - | - |
| `deploymentDisplayName` | string | 1.24012.0 | Your organization's name, for example in the sidebar and announcements |
| `deploymentDisplaySubtitle` | string | 1.24012.0 | Optional detail after that name in the account-menu header |
| `deploymentLogo` | string | 5.11492.0 | A logo at the bottom left, replacing the user's initials, and in announcements |
| `endUserAttribution` | boolean | 1.25927.0 | The signed-in user's identity |

Without `deploymentDisplayName`, users see the inference provider's name or none. The Admin Console sets the name automatically and does not offer the subtitle or the logo.

`endUserAttribution` reaches beyond the screen: it also adds the identity to Claude's system prompt and sends it to your OpenTelemetry collector as `enduser.id`. The identity comes from sign-in, or is the OS login name when sign-in gives none.

For the logo, choose an image in Setup, or write `data:image/png;base64,` followed by the file's base64 text. Line breaks are ignored and a web address is not read. The limits are 32,768 characters (a file of about 24 KB) and 1,024 pixels a side. Non-square pictures are cropped. Unset means no logo.

An MDM profile holding only the logo, or the logo with app-behavior keys only, leaves settings from other sources in force. It shares the costs of an `organizationAnnouncement` profile. Update all devices first. A first profile blocks WSL (see `disableWslSessions`). Over a Setup configuration, it takes Code's shell offline on macOS and Linux until Setup sets `allowedEgressHosts`.